**Limiting Claude in Chrome's site access across an organization**

A Team or Enterprise admin who wants to decide which websites Claude in Chrome can reach has two approaches. One confines Claude to a set of approved sites, and the control for that is an allowlist. The other keeps Claude off particular sites no matter what permissions a user has granted, and that control is a blocklist. Together these are the organization-level controls for Team and Enterprise plans.